To see in the Azure portal whether Anthropic's service principal for Claude's customer-managed encryption keys (CMEK) on Azure Key Vault is present, search **Microsoft Entra ID > Enterprise applications** for `anthropic-cmek-client-us` after clearing the default application-type filter. This Azure CLI command creates it, and the `id` field in the output is the value to copy:

```bash
az ad sp create --id 8635ae1a-3e5d-44e8-a4ed-e0f614466f87
```

An "already exists" error calls for looking up the `id` with `az ad sp show`:

```bash
az ad sp show --id 8635ae1a-3e5d-44e8-a4ed-e0f614466f87 --query id -o tsv
```